**Pull request description: hillclimb adapter for our data-analysis agent logs**

*Why.* Our agent logs each run as one JSONL file of events. That is not the `.claude/hillclimb/<flow>/` layout, so the built-in adapter of the Claude API skill's hillclimb report tooling does not fit our directory. This change adds our own.

*Scope.* One function that satisfies `adapter.load(path) -> dict`, which is the whole contract. It reads the log files and returns a dict matching the hillclimb state schema (v2), including the required `metrics`, `variants` and `examples`. The build step passes that dict to `render.render(state)`, copying the one-liner in `build-report.mjs`. The renderer is untouched, because it is indifferent to where a conforming state originated.

*Event mapping.* Each log event becomes a `Turn`, shaped `{role, content, name?, thinking?, attachments?}`, in the rep's `transcript`:

| Log event | `role` |
|---|---|
| instructions | `"system"` |
| question | `"user"` |
| reply | `"assistant"` |
| tool invoked | `"tool_call"` |
| tool returned | `"tool_result"` |

Those five values are the complete set, so no event maps to anything else.

*Plots and reasoning.* A generated plot is attached to the turn that made or used it, where it renders below that turn's text. Logged extended thinking goes into `thinking` and appears as a collapsible block.

```json
{
  "role": "assistant",
  "content": "Revenue peaks in **March**.",
  "thinking": "Group by month, then plot the totals.",
  "attachments": [
    { "kind": "image", "ref": "plots/case3.png", "alt": "Monthly revenue" }
  ]
}
```

*Please check.* Each `ref` path is written relative to the flow root.